Tomás reviews his company's cloud bill and finds many 10 GiB disks belonging to agent sessions nobody has touched in weeks. He had expected them to vanish when the sessions went quiet.

This follows from the defaults of the `cma-sandboxes` Helm chart, which runs self-hosted Claude Managed Agents sandboxes on Kubernetes. The sandbox's worker stops 30 minutes after a session goes idle (`sandbox.idleTimeout`), but the `/workspace` volume survives that idle suspend and is deleted only with the sandbox. A suspended sandbox holds its disk until the session ends, or until the dispatcher, a separate pod the chart installs, deletes it after `dispatcher.retentionDays` idle days. The default of 0 turns that deletion off.

Tomás sets a retention period in the settings file, accepting that the workspace goes when the sandbox is deleted:

```yaml
dispatcher:
  retentionDays: 14
```